**Finding the words to show a customer**

Responses from the Claude API contain a list of content blocks, so a chat application has to pick out the one to display. Anthropic's Python support example selects by type and takes the earliest match, as it does here for the reply that follows a tool call:

```python
response_text = next(
    (
        block.text
        for block in follow_up_response.content
        if block.type == "text"
    ),
    None,
)
if response_text is None:
    raise Exception("An error occurred: Unexpected response type")
```

An empty search yields `None` and triggers the exception. The type being matched is `text`.